**Q: Can I run two Claude Managed Agents sessions with memory directly on one machine and skip the containers?**

That would cause collisions. Managed Agents memory stores mount at a fixed path on the sandbox filesystem, so two sessions on one unvirtualized machine would read and overwrite each other's memories. The self-hosted sandboxes README in Anthropic's claude-quickstarts repository recommends one container per session as the way to run more than one session per host once memory is attached. The `docker-memory/` demo works this way, with each container downloading its session's memory store to `/mnt/memory/...`, and that demo's README covers the mechanics.